**Q: Is there a metric in the TypeScript Agent SDK for when actual content starts streaming, as opposed to the stream just opening? And does thinking count?**

Use `first_content_frame_ms` on `SDKResultMessage`, the final `type: "result"` message. It is the time in milliseconds until the first `content_block_start` or `content_block_delta` stream event. Thinking blocks do count as content, so when a response begins with a thinking block, that block sets the value. The opening of the stream is a separate measurement, `ttft_stream_ms`, which runs until the first `message_start` event.

`first_content_frame_ms` is optional, is present on the success arm only (`subtype: "success"`), and requires Agent SDK v0.3.260 or later.

```typescript
if (message.type === "result" && message.subtype === "success") {
  console.log(message.ttft_stream_ms, message.first_content_frame_ms);
}
```